**Is there a way to pull one exact version of a skill from the Claude Skills API? I already know the skill ID and the version.**

Yes. The Get Version operation of the Claude Platform Skills API takes both values in the path:

```
GET /v1/skills/{id}/versions/{version}
```

Replace `{id}` with the skill's ID, for example `skill_abc123`, and `{version}` with the version you want. Each shorter path does something else: dropping `{version}` gives `GET /v1/skills/{id}/versions`, which lists the skill's versions, and dropping `/versions` as well gives `GET /v1/skills/{id}`, which retrieves the skill.